A data analyst at a retail chain works in a Google Cloud project, where her team reaches Claude through the Anthropic-managed offering. She wants to see which product sheets have been uploaded, and she has the `gcloud` command-line tool set up.

For Google Cloud (Anthropic managed), List Files (`GET /v1/files`, beta Files API) lives under `claude.googleapis.com`, with the project and workspace written into the URL path:

```bash
curl https://claude.googleapis.com/v1/projects/$ANTHROPIC_GOOGLE_CLOUD_PROJECT/locations/global/workspaces/$ANTHROPIC_GOOGLE_CLOUD_WORKSPACE_ID/invoke/v1/files \
    -H 'anthropic-version: 2026-10-21' \
    -H "Authorization: Bearer $(gcloud auth application-default print-access-token)"
```

The location segment is `global`, and the path ends in `/invoke/v1/files`. The bearer token is the access token printed by `gcloud auth application-default print-access-token`, which the shell substitutes into the `Authorization` header. She sets the two environment variables for project and workspace ID, runs the command, and reads the file metadata in the `data` array.